Status 400 is the response when a request reaches Claude through OpenAI SDK compatibility while asking Claude to work out for itself whether, and how much, to think. A developer debugging that failure should look at the thinking type in the request. The value responsible is `"adaptive"`, the type that selects adaptive thinking. It belongs to the set of thinking types on the Claude Messages API, yet the OpenAI SDK compatibility endpoint returns an error for it.